**Q: I figured the initiating-coverage skill uses the same forward EBITDA number for precedent deals as for trading comps. True?**

Not quite: the two methods use different periods. In the Task 3 valuation workflow of Anthropic's anthropics/financial-services repository, the trading-comps step uses NTM (next twelve months) EBITDA. The precedent-transactions step multiplies the target's LTM (last twelve months) EBITDA by the precedent median LTM EV/EBITDA multiple to get implied enterprise value. With the workflow's illustrative figures:

```
Implied EV (Precedent) = $500M × 15.8x = $7,900M
```

The workflow also notes that precedent multiples are typically 10-20% higher than trading comps because of control premium and synergies.